Replies from Claude arrive normally in a greeting-card maker's verse writer, but two new features fail: a length check before sending, and a bulk run for the Mother's Day range. The app calls Claude Platform on AWS with an IAM role that was granted only `CreateInference`. Although the three routes share the `/v1/messages` path, each maps to its own action:

```text
POST /v1/messages                CreateInference
POST /v1/messages/count_tokens   CountTokens
POST /v1/messages/batches        CreateBatchInference
```

`CreateInference` authorizes sending a message and nothing more. The length check counts tokens, so it needs `CountTokens`, and the bulk run creates a batch, so it needs `CreateBatchInference`. In the policy each name carries the service prefix, as in `aws-external-anthropic:CountTokens`.